A publisher using a manuscript-editing service says it has never received any access records and asks where they are. The service's developer, whose company offers Enterprise Frontier Safeguards (EFS) on Claude Platform, first suspects a delivery setting on the publisher's side.

Nothing is misconfigured there. Access Transparency records are not sent directly to a platform's customers. They go to the platform's own Compliance API Activity Feed, so that feed is where the developer checks them.

A second limit shapes the reply to the publisher. On Claude Platform, there is currently no Access Transparency record for safety data in a bucket. The publisher's Sealed Safety Data therefore has no such record, and the developer should not expect to find one for it in the Activity Feed.